A homework-help site still runs one feature on an older Claude model and wants it to work through algebra problems before replying. The developer plans to allow 500 tokens of reasoning and wants to check that figure first.

Older models in the Claude API turn on extended thinking with an explicit budget: `thinking: {type: "enabled", budget_tokens: N}`. Two limits apply to N. It must be at least 1024, which rules out 500, and it must be less than `max_tokens`. These TypeScript SDK fields satisfy both:

```typescript
max_tokens: 16000,
thinking: { type: "enabled", budget_tokens: 2048 },
```

This form is for older models. `budget_tokens` is deprecated on Opus 4.6 and Sonnet 4.6, and it returns a 400 on Fable / Mythos 5/5.1/5.2, Opus 4.7+, Sonnet 5+, and Claude Haiku 5.5, which use adaptive thinking.